Rafael operates the global load balancer for a database service with clusters in Oregon and Belgium. For MCP (Model Context Protocol) tool calls, the balancer must terminate TLS and parse the entire JSON body to find `"region": "us-west1"` before it knows which cluster should receive the request.

SEP-2243 (created 2026-02-04, status Final) addresses this friction on the Streamable HTTP transport. The server's developers annotate the `region` parameter in the tool's `inputSchema`:

```json
{
  "region": {
    "type": "string",
    "description": "The region to execute the query in",
    "x-mcp-header": "Region"
  }
}
```

The client detects the `x-mcp-header` annotation and automatically adds `Mcp-Param-Region: us-west1` to the HTTP request. Rafael's load balancer can then route on that header without parsing the body. He needs the server team to add the annotation, because its use is optional for servers. The proposal is preserved as accepted, and the current MCP specification holds the authoritative requirements.